**Q:** Does an agent have exactly one caller on the shell? I've seen "async tools" mentioned for Claude Managed Agents and wonder whether that changes anything.

**A:** It does change the picture. When a Claude Managed Agents (beta) session uses async tools, the agent calls its tools from scripts. More than one of those scripts can use the shell, which is the shell session where the built-in `bash` tool runs its commands. So in a session with async tools, don't design around a single user of the shell: several scripts can use it. This script-based calling describes sessions with async tools specifically.